Claude Platform OAuth is a Beta Service, and Linked billing, the feature that lets an app bill Claude usage to a customer's own Claude organization, is part of it. A Beta Service is prerelease software that Anthropic provides under your agreement with it, such as the Commercial Terms of Service, together with the Service Specific Terms. During the beta, the endpoints, the parameters and the behavior can all change. The service might not be suitable for production use.